**Questions and answers: limiting what Claude reaches through the local Microsoft 365 connector**

*Where are the limits set?*
They are set in the `managedMcpServers` entry of the local Microsoft 365 connector for Claude Desktop. There an administrator can change which read scopes (Microsoft Graph permissions) are requested, grant write scopes, and block content according to its sensitivity label.

*If I shorten the `scope` field, does the removed access end?*
No. A narrower `scope`, or a removed one, shrinks what the connector requests the next time the user signs in. The tokens that the app registration can obtain stay as broad as before, because Microsoft Entra puts every scope previously consented for the app into the tokens it issues, regardless of the request.

*How is access revoked?*
Remove the consent. In the Microsoft Entra admin center, go to **Enterprise applications**, open the connector's app, and remove the consent under **Permissions**.

*Does blocking by sensitivity label affect OneNote?*
Yes. Once the entry contains a `sensitivityLabels` list, the connector refuses all OneNote pages.

*Are there other limits on OneNote?*
There are two. OneNote isn't available when `azureCloud` is set to `us-gov-high` or `us-gov-dod`. Where it is available, Claude cannot search the text of pages, since OneNote has no such search, and it identifies a page from its notebook, section, title, and date.

*Which scopes stay no matter what I list?*
`User.Read`, which reads the signed-in user's profile, and `offline_access`, which refreshes tokens without a new prompt, are always requested.